Priya runs IT for a logistics firm, and several engineers share each build workstation. She has been pasting the same company-wide coding guidance into every repository so that Claude Code follows it, and the copies keep drifting apart.

Claude Code supports a centrally managed CLAUDE.md for this. A CLAUDE.md is a markdown file of persistent instructions that Claude reads when a session starts. The managed version is deployed by the organization and covers all users on a machine, whichever repository they open, so Priya can maintain one file for guidance that holds everywhere.

Some instructions concern only one codebase, such as the build commands of the routing service. Those don't belong in the managed file. The team that owns the repository should commit a project CLAUDE.md for them instead.